`--release-idle-session-min` takes over slot release on a Claude Code self-hosted runner as soon as a session's child process initializes. At that moment the runner clears the count kept for `--startup-timeout-min`, so the startup timeout no longer applies to that session. For a child that is alive but stuck, the flag to set is `--kill-session-after-min`. These flags belong to the runner, which executes cloud sessions on your hosts in self-hosted environments (public beta, Team and Enterprise plans).

```bash
claude self-hosted-runner --release-idle-session-min 30 --kill-session-after-min 240
```